**Allowed domains and Claude invite links**

The allowed domains list determines who can join a Claude Team or Enterprise organization through its invite link, the shared link that replaces individual email invitations. Only users whose email address is on one of the listed domains can join. Everyone else sees an error. A person who believes the error is incorrect should contact their admin.